A buyer notices that one bracket appears as `PN-4471-B` in one system, `4471B` in a second and `4471_B` in a third, and she wonders whether the plant has a deeper records problem. The data-consolidate skill in Anthropic's Claude for Manufacturing plugin classifies this as Class 2, format drift: the same part written with different punctuation. It means nothing about the business. The skill's reference calls it the most common class by volume and the least interesting. Format drift is detected when rungs 1–3 of the normalization ladder, the numbered steps that test whether a cleaned-up key finds a partner, produce a match. The proposed fix is to apply the punctuation and case normalization, with the normalization shown.